Oral-history interviews wander from topic to topic, and the archivist preparing them for an AI lookup tool has no headers to split on. Cutting at fixed lengths keeps separating sentences that belong to the same story. She would like pieces that follow meaning instead.

Semantic-based chunking matches that wish. In RAG (Retrieval Augmented Generation), chunking is the step that breaks documents into pieces for retrieval into prompts. As the Claude Academy course "Claude with Amazon Bedrock" describes it, the semantic-based strategy groups related sentences or sections using NLP (natural language processing) techniques, rather than counting characters or following headers.

The benefit is more relevant chunks, and the drawback is that the approach is costly. The archivist should weigh that cost against the two other main strategies, size-based and structure-based, by testing on her own transcripts.